**Q: I'm breaking our Linked billing work into tickets. What order should they go in?**

For Linked billing, the beta Claude Platform OAuth feature that lets customers pay for Claude usage through their own Claude organization, use this sequence:

1. Set up your OAuth app.
2. Link and bill a test customer.
3. Test and publish the app.

One small ticket has to come before step 2. Until the app is live, only its test users can link it, so first add your test customer's approver as a test user. That approver needs the Admin or Billing role in the test customer's organization. Leave room for rework, because endpoints, parameters, and behavior can change during the beta.